The `plugin/` and `evals/` directories are the two parts of the layout described in the README of anthropics/k12-teacher-skills, the repository of agent skills included with Claude for Teachers. `plugin/` holds the main skill content bundled as a plugin, and it also includes teacher-focused third-party MCP servers that are available for users to enable. `evals/` contains the evaluation framework and guidance on adapting it to one's own use case.